**Allowing one tool made the whole server vanish**

Hoping to save lawyers some clicks, Noor, an admin at a law firm, marks a case-search tool as "allow" in the Enterprise Admin Console. Soon the entire MCP server disappears from the Claude add-in in Word.

The Claude for Microsoft 365 add-in can't apply tool rules, so any rule removes the whole server from the add-in, even one set to "allow". Who loses it depends on where the rule sits:

- A rule in the server's "Tool policy" removes it for all members, and a group's permission policy can't clear that rule.
- A rule in a group's permission policy removes it for every member of that group, even someone whose other group selects the server without a rule.

Noor can remove her rule to restore the server. Claude Desktop uses the same rules, so removing a "blocked" rule would let that tool run in both products.